An operations analyst has just received a vendor comparison from Claude, based partly on brochures he uploaded. His meeting starts in twenty minutes, and he needs to know which statements to verify first.

A source-grounding prompt helps him sort them. Source grounding means having Claude cite where each claim came from, which makes checking against an external source easier. Claude Academy suggests sending this in the conversation after Claude has generated the output:

```text
For each factual claim in your answer, tell me where it came from. Quote the exact passage from the source and include the link or page number. If a claim comes from your general knowledge, label it "unsourced" so I know what to check first.
```

The quoted passages and page numbers let him compare claims directly with the brochures. The "unsourced" label marks statements drawn from Claude's general knowledge, so he starts his research there.